**After I generate a replacement CA for our tunnel, `ca.key` just sits in a folder. How do I create it, and when does it get moved?**

For a Claude Enterprise MCP tunnel where you supply the certificate authority (CA) and its key, start in a new, empty directory with OpenSSL 3 and create a CA for this tunnel only:

```bash
(umask 077; openssl req -x509 -newkey ec -pkeyopt ec_paramgen_curve:secp384r1 \
  -pkeyopt ec_param_enc:named_curve -nodes -sha384 -days 1825 -keyout ca.key -out ca.crt \
  -config <(printf '%s\n' '[req]' prompt=no distinguished_name=dn x509_extensions=ca \
    '[dn]' 'CN=MCP Tunnel CA' '[ca]' basicConstraints=critical,CA:TRUE,pathlen:0 \
    keyUsage=critical,keyCertSign,cRLSign subjectKeyIdentifier=hash))
```

The command writes `ca.crt` and `ca.key`. You deploy both files to issue the new server certificate. After the certificate check passes and the proxy has been restarted or reloaded, move `ca.key` from that directory into your secrets manager. Never use your company CA here, because the deployment stores the key.